**Q: I want Claude to draft the note disclosing my AI use. What do I put in the first prompt?**

The first step in drafting an AI diligence statement with AI is to describe the project and the specific tasks AI performed. More detail yields a more precise and useful statement. A good prompt names the tasks, the material you supplied, your review, and your corrections and additions:

```
I need to write an AI diligence statement for a competitive landscape analysis. I used Claude to summarize five competitors from press releases and SEC filings I provided. I reviewed each summary against the original documents, corrected two errors, and added our team's strategic interpretation. Please draft a statement I can include at the end of this report. Keep it concise but specific.
```